# Is Claude Code's PowerShell tool already on? A decision guide

The PowerShell tool, which is in preview, lets Claude run PowerShell commands natively in Claude Code. Whether you need to enable it depends on your platform and, in one case, on how your session connects.

**Windows without Git Bash.** Do nothing. Claude Code enables the tool automatically.

**Windows with Git Bash, on a claude.ai or Console account.** The tool is on by default. Set `CLAUDE_CODE_USE_POWERSHELL_TOOL` to `0` if you want it off.

**Windows with Git Bash, in an Amazon Bedrock, Google Cloud's Agent Platform, or Microsoft Foundry session.** Set `CLAUDE_CODE_USE_POWERSHELL_TOOL=1` to enable it.

**Linux, macOS, or WSL.** The tool is opt-in and needs PowerShell 7 or later. Install `pwsh`, make sure it is on your `PATH`, and then set the variable to `1`.

The variable can live in your environment or in `settings.json`:

```json
{
  "env": {
    "CLAUDE_CODE_USE_POWERSHELL_TOOL": "1"
  }
}
```

## Which PowerShell runs on Windows

Claude Code auto-detects `pwsh.exe`, the executable for PowerShell 7+, and falls back to `powershell.exe` for PowerShell 5.1. That fallback is specific to Windows, since the other platforms require version 7 or later.

## What changes once the tool is enabled

Claude treats PowerShell as the primary shell. Bash stays within reach on a Windows machine that has Git Bash installed, where the Bash tool remains available for POSIX scripts.